**Database queries in async callbacks before Java 21**

An application on a Java version older than 21 cannot use virtual threads, yet its async Claude API callbacks may still block, for example while querying a database. A cached thread pool covers that case. The latest version of the Anthropic Java SDK accepts it through the `completionExecutor` builder method:

```java
AnthropicClientAsync client = AnthropicOkHttpClientAsync.builder()
    .fromEnv()
    .completionExecutor(Executors.newCachedThreadPool())
    .build();
```

After upgrading to Java 21 or later, the argument can become `Executors.newVirtualThreadPerTaskExecutor()`.